**Design note: limiting context use when the API belongs to someone else**

*Problem.* An agent built on the Claude API depends on a third-party expense service. Each line item arrives with extensive metadata, including receipt URLs, approval chains and merchant details. A budget analysis needs only part of that data, and the team cannot change what the service returns.

*Approach.* Programmatic Tool Calling (PTC) suits tools that a developer cannot modify directly. Claude writes code that is invoked in the Code Execution environment, and this lowers the amount of context that the tools consume. The saving comes from filtering: the code strips out irrelevant content before the model's context window receives it, in the way that grepping pulls key information out of a large, noisy file. Token consumption can drop dramatically as a result.

*What the team still controls.* The tool definitions sent to the Messages API remain the team's to write. The Python definitions in the Claude Cookbook PTC tutorial (November 24, 2025) offer two patterns to copy.

On the input side, each definition has `input_examples`, a list of sample input objects that conform to the tool's schema. For the budget lookup, whose schema requires a `user_id` string, the list is:

```python
"input_examples": [
    {"user_id": "ENG001"},
    {"user_id": "SAL002"},
    {"user_id": "MKT001"},
]
```

On the output side, each description contains a "RETURN FORMAT" passage. It says whether the JSON string holds an unwrapped array or a single object, directs parsing with `json.loads()`, and shows an example result.